# Worked Example: A Hook Rewrites a Call After Auto Mode's Review

Priya works in a Claude Code terminal session with auto mode on, so the server's classifier reviews each checked action before it is approved automatically. Her setup includes a hook that changes the input of some tool calls.

Claude sends one response containing two calls. The first is denied:

```text
a hook changed this call's input after auto mode reviewed it
```

The server reviewed one input, and a different input was about to run, so the review no longer applies. The denial passes no judgment on whether the action is safe. A mod that edits input triggers the same denial. The second call is denied as well:

```text
another call in this response was changed after auto mode reviewed it, or could not be confirmed unchanged
```

Claude is free to issue both calls again, which gives the server a chance to review them. Priya's only duty at this stage is to answer a permission prompt if one opens.

Suppose Claude then replies that auto mode couldn't check the call. Now she has to choose between two fixes:

- **Stop the change.** She runs `/hooks` at the prompt to look for a hook, and `/plugin`, which shows the active mods in a terminal session. The culprit may have changed this call or an earlier call in the same response. She turns it off, or asks her administrator to.
- **Approve the call herself.** She switches to Manual mode.

Priya finds the hook and turns it off. The last step is the same for both fixes: she asks Claude to try the call again.